**Q: How does the sample `AuthSystem` class in Anthropic's "Scaling agentic coding across your organization" guide store and check passwords?**

It uses the `bcrypt` library. The class comes from the guide's test-driven development example, where it appears as Claude Code's response. At registration, the password is hashed before the user is created:

```python
password_hash = bcrypt.hashpw(password.encode('utf-8'), bcrypt.gensalt()).decode('utf-8')
```

A password reset applies the same call to `new_password` before updating the database. At login, the helper `_verify_password` compares the submitted password with the stored hash:

```python
return bcrypt.checkpw(password.encode('utf-8'), password_hash.encode('utf-8'))
```

Registration and reset therefore pass the database a hash string in place of the plain password.